`--format jsonl` is the output setting that scripts should use when reading lists and streams from the Anthropic CLI (`ant`), the shell tool for the Claude API. The alternative `yaml` is unsuitable for this because the `yaml` form of lists and streams changes in `ant` 2.17.0, becoming one YAML list.

```sh
ant beta:sessions:events list --session-id session_01... --format jsonl
```